**`anthropic-efs-user-profile` across Google Cloud and Azure**

`anthropic-efs-user-profile` marks a customer-held key with the customer's user profile ID for Enterprise Frontier Safeguards (EFS) on Claude Platform. It is added alongside the organization label or tag, and its value is written differently in each cloud.

| Cloud | Form | User profile ID |
| --- | --- | --- |
| Google Cloud KMS | Label | Lowercase |
| Azure Key Vault | Tag | Capitals kept |